An app that needs both a Zoom meeting's information and live notice of what happens in that meeting can combine two mechanisms: a REST API request for the details, followed by webhooks that report the meeting starting, the meeting ending, and participants joining or leaving. This pairing is documented as a common integration pattern in the Zoom plugin for Claude, a partner-built plugin in the GitHub repository anthropics/knowledge-work-plugins. The guide that covers it is titled "Meeting Details with Event Subscription", and its file is `skills/general/use-cases/meeting-details-with-events.md`.